Weekly recaps in a fantasy-football league app are supposed to be cheeky for winners and gentle for losers. The developer got that variety on Claude Haiku 4.5 by adjusting randomness numbers per request, and asks which values to carry over to Claude Haiku 5.5.

None of them carry over. Migrating to Claude Haiku 5.5 includes removing the sampling parameters `temperature`, `top_p` and `top_k` from Messages API requests. Prompting guides the model's behavior instead, so the tone is stated in words:

```json
{
  "model": "claude-haiku-5-5",
  "max_tokens": 16000,
  "messages": [
    { "role": "user", "content": "Recap this matchup. Tease the winner playfully and go easy on the loser." }
  ]
}
```

All three fields should be omitted, so he checks shared request helpers for defaults that add any of them and writes a tone instruction for each kind of recap.